Putting together an inventory of the software her team uses, operations analyst Layla Mutasa has reached an advertising plugin. She has noted its data and action tools and wants the rest of the names on record exactly as published.

Windsor.ai for Paid Media, a plugin in the Claude marketplace for managing and reporting on ad campaigns, lists these further tools. Four have "destination" in their names:

- `get_destinations`
- `get_destination_setup_info`
- `get_destination_tasks`
- `create_destination_task`

Four more appear alongside them:

- `get_current_user`
- `get_subscription_url`
- `get_windsor_login_url`
- `contact_windsor`

The listing presents these as names only, without explaining their inputs or outputs, so Layla's inventory can record them verbatim. They sit in the same tool list as entries such as `get_data` and `execute_action`.